Before his small design studio adds anything new to Claude, the IT administrator writes down exactly what the addition contains. A colleague has asked for the Hugging Face listing from the Claude marketplace, so he needs its full inventory.

The listing, at claude.com/marketplace/plugins/hugging-face, provides access to Hugging Face Hub information and Gradio AI applications, and it names ten tools:

1. `hf_whoami`
2. `space_search`
3. `model_search`
4. `model_details`
5. `paper_search`
6. `dataset_search`
7. `dataset_details`
8. `hf_doc_search`
9. `gr1_flux1_schnell_infer`
10. `gr2_0_abidlabs_easyghiblis_ndition_generate_image`

He copies the names into his records exactly as they are spelled, including the long final one. The listing gives these ten tools by name only, without a description of each, so the names are what his inventory holds.